`skill.prompt`, `attribution.text`, `session.compact`, `settings.read`, and `telemetry.log` are Claude Code events on which a user's mod's hooks don't run by default when the built-in guard (`sec-default@builtin`) loads. In order, they represent a skill's text as it's expanded for Claude, commit or pull request attribution text, a compaction of the conversation, a read of settings such as a mod's `$.settings.read` call, and a record bound for an OpenTelemetry collector. The guard passes over `telemetry.log` in v2.1.328 or later. A mod is a plugin that runs code inside Claude Code.